When a company wants Claude to learn how its own teams work, including house procedures, subject-matter knowledge and established best practices, it can package that expertise and hand it to Claude. Anthropic's pre-built skills, such as the ones for Excel, PowerPoint and PDF, are a different category and are not written by the customer. An expertise package that the organization authors for this purpose is called a custom skill.